**Where subagent transcripts land in external storage**

Transcripts produced by subagents are mirrored to external storage too, not only the main conversation. An adapter implementing the Claude Agent SDK's `SessionStore` interface can recognize them from the key it receives. Besides the project key and session ID, that key has an optional third field, and for a subagent its value follows the pattern `subpath: "subagents/agent-<id>"`. The field has the same name in the Python key type:

```python
class SessionKey(TypedDict):
    project_key: str
    session_id: str
    subpath: NotRequired[str]
```